A backend developer named Tunde is splitting a warranty-review agent into small helpers on the Claude API. His first draft hands every helper the entire toolbox and a vague instruction to "investigate."

The claims agent in the Claude Cookbook's "Cost Optimization on the Claude API" (August 9, 2026) scopes its helpers more tightly. Each Haiku subagent runs its own tool loop on one well-scoped task and receives only the tools that task needs. Two of its five task and tool pairs, in Python:

```python
(
    "Report coverage in force, policy status, inception date, exclusion codes, and excluded drivers.",
    {"get_policy"},
),
(
    "Report the repair estimate total and the payout after deductible.",
    {"lookup_repair_estimate", "calculate_payout"},
),
```

The policy subagent can only call `get_policy`, and the payout subagent gets `lookup_repair_estimate` and `calculate_payout`. Tunde can do the same by writing one reporting sentence per helper and listing its tools beside it. In the Cookbook's design the subagents report facts and a separate Sonnet call decides.